**My binary already calls `tracing_subscriber::fmt::init()` at startup. Is that enough to watch Claude API traffic while I chase a bug?**

That covers half of it. The Anthropic Rust SDK (in beta) logs through the `tracing` crate, and seeing each request and response takes two things together: a `tracing` subscriber, and the environment variable `RUST_LOG=anthropic=debug` set when the program runs. Your existing line provides the subscriber:

```rust
tracing_subscriber::fmt::init();
```

What remains is to run the program with the variable set:

```bash
RUST_LOG=anthropic=debug cargo run
```

With both in place, the SDK shows every request that it sends to the Claude API and every response that comes back. `tracing_subscriber::fmt::init()` is one example of a subscriber, so a different one can fill that role.